**In the Windsor.ai YouTube plugin, video-insights is the reporting piece, correct?**

Yes. Within Windsor.ai for YouTube & Video, a read-only Claude marketplace plugin made by Windsor.ai, `video-insights` reports on YouTube channels through Windsor.ai. Its coverage includes daily views, watch time, average view duration, likes, comments and shares, plus subscribers gained and lost. It also reports top videos, ranked by views, watch time or engagement. Setup belongs to a different component, `video-get-started`, and multi-step investigations such as diagnosing a drop in views belong to `video-analyst`.